One measure to track for 30 days, paired with a next project to hand off, is among the takeaways Anthropic promises from a workshop. According to Anthropic, attendees also come away with a scheduled run that leaves work waiting every morning, plus automated code review on every pull request along with a REVIEW.md. They also have a spec for their own project, whose first piece has been built, tested and placed in a reviewed pull request. The workshop is Claude Code, Level 2.